How many different sessions invoked a particular plugin on a given day? The Claude organization Analytics API answers with `distinct_session_plugin_used_count`, a field typed as number or null. A null value occurs on aggregated rows where a distinct count cannot be computed. For Claude Code sessions the field sits in the `AnalyticsPluginClaudeCodeMetrics` object, and for Cowork sessions it sits in `AnalyticsPluginCoworkMetrics`.